Red-team simulations, training, and risk modeling can be built out of threats, and Doppel's Claude Marketplace listing says its platform does this. The aim is to harden what attackers target, which the listing identifies as people, AI agents, and workflows. Within Doppel, a Claude-powered social engineering defense platform, this capability is named Human Risk Management.